Amara has just finished the authentication code for a school district's Zoom chat project, and the principal is eager to see clickable choices and fill-in fields for reporting absences. She wonders whether to build those now or check the basics first.

The Team Chat get-started guide in the Zoom plugin, found in Anthropic's knowledge-work-plugins repository, recommends validating a Zoom Team Chat integration with a minimal smoke test, a very small trial run. The test depends on the integration type. For the user type (Team Chat API, messages appear as the user), she sends one plain text channel message. For the bot type (Chatbot API, messages appear as a bot), she sends one plain text bot message.

Advanced features such as buttons, forms and slash commands are added only after that test, so the principal's form waits until Amara has sent her one plain message.